# Office hours: what a workspace controls on Claude Platform on AWS

Notes from a session for team leads who each own a workspace, the unit that inference and resource requests target on Claude Platform on AWS.

**Amara asked how to invite a new hire to her workspace.** Adding users to individual workspaces, or removing them, isn't available. AWS IAM policies on the workspace ARN decide who has access. Membership of the organization goes through AWS IAM as well, not the Admin API, parts of which this platform doesn't currently provide.

**Leo wanted the Claude Code workspace with automatic rate limits.** It isn't currently offered, nor is the Claude Code Analytics API. His team's Claude Code activity shows in the general usage view, as there is no dedicated screen.

**Mei assumed her workspace's AWS region fixed where models run.** The region sets the gateway endpoint she calls and scopes the AWS-side resources: IAM, CloudTrail and billing. It leaves the inference location open. To pin that, she can send `inference_geo` with each request (Claude 4.6 and later models only, as earlier ones return a 400 error) or configure a workspace default.

**Raj asked which geography setting is used.** The order has three steps:

1. The request's `inference_geo`, when present.
2. The workspace's `default_inference_geo`, when the request omits the parameter and a default is configured.
3. `global`, when neither exists.

He also heard that `allowed_inference_geos`, the other workspace-level geography control, is available on Claude Platform on AWS.